**What is Rivet in the Zoom plugin's skills folder? Is it something I load in the browser?**

No, it belongs on the server. The partner-built Zoom plugin in Anthropic's knowledge-work-plugins GitHub repository includes a `rivet-sdk` skill, and its overview describes Rivet, also called the Zoom Rivet SDK, as "a server-side framework for Zoom integrations in JavaScript/TypeScript." You would use it when writing backend code in either language that connects an application to Zoom.

The overview sends readers to the skill's `SKILL.md` for full documentation and navigation. It also links to pages on architecture and lifecycle, high-level scenarios, a getting started pattern, a multi-client pattern, a reference map, sample validation and common issues.